Something ran up a lot of tokens on Tuesday afternoon, and the on-call engineer at a media startup wants to find the moment it started. A total for the whole day tells him too little.

In the Usage and Cost Analytics API, which Anthropic offers in beta for Claude Console and Claude Enterprise organizations, results can be split into buckets, meaning slices of time that each carry their own usage and cost figures. Three sizes are available: daily, hourly, and per-minute. He can look at daily buckets to confirm that Tuesday stands out, move to hourly buckets to find the afternoon hour, and then use per-minute buckets to locate the start. The data typically refreshes within 4 hours and can take up to 24, so the most recent activity may not appear yet.